Brandon Clark publishes a date-parsing package on npm and a related one on PyPI. Neither feels famous, and he wonders whether his numbers are large enough to earn free access to Claude.

Anthropic's Claude for Open Source Program, which offers 6 months of free Claude Max 20x, invites maintainers and library authors whose packages others build on. Meeting any one of three thresholds puts him in that category: 500 or more dependent repos, 100 or more dependent packages, or 200,000 or more combined monthly downloads across any registry, such as npm, PyPI, crates.io, RubyGems, or similar.

The word "combined" matters for Brandon. If his npm package draws 120,000 downloads a month and his PyPI package draws 90,000, the total of 210,000 clears the download threshold, and he fits the description of who should apply.